**Q: Does the summary at the top of a `/pre-meeting` doc tell me whether the client's portfolio is suitable for them? I assumed that was the point of it.**

No. In Claude for Financial Advisors, Anthropic's plugin of advisor workflows, the `/pre-meeting` template says the Executive Summary makes no suitability call. The summary is two or three sentences for the advisor to read before walking into the meeting. It says where the household stands, names the one or two things that will shape the conversation, and flags anything already awaiting a decision, such as an open client request or a commitment the advisor made. It also may not contain anything that the later sections of the prep document don't support.